Roughly three times as many distinct domains, at about 30% lower cost per domain, is what Claude Opus delivered compared with Claude Sonnet in a test of deep pivoting, the practice of tracing a threat actor's unique details to related infrastructure. An Opus run cost about double a Sonnet run, yet the larger yield made each domain cheaper. The test, held October 5 to 14, 2026, was run by the phishing defense company Doppel and is reported in Anthropic's case study.